Meeting materials and attorney input are what draft minutes get built from when Claude follows this skill; no live record of the meeting is taken. Attending the meeting and capturing real-time discussion are both listed among the things it does not do. The skill in question is board-minutes, found in the corporate-legal plugin of Anthropic's GitHub repository anthropics/claude-for-legal.